Cache diagnostics has stable status. The feature compares consecutive requests and identifies where the prompt prefix diverged, which helps explain unexpected prompt cache misses. Two platforms are listed as supporting it, each at the stable level: the Claude API, and Claude Models on Google Cloud (Anthropic managed).